"Script not found" shows up whenever Claude has moved into a subfolder. Mei, who automates checks for a documentation repository, wrote her automatic check with a relative path, and it only resolves from the repository's top level. Her workaround, an absolute path under her home folder, breaks for teammates.

Claude Code hooks, the handlers that run automatically at lifecycle events, support path placeholders for this. They locate a script relative to the project or plugin root, whatever the working directory is when the hook runs. There are three: `${CLAUDE_PROJECT_DIR}` for the directory the session started in, `${CLAUDE_PLUGIN_ROOT}` for a plugin's installation directory, and `${CLAUDE_PLUGIN_DATA}` for a plugin's persistent data directory. Mei's script belongs to the project, so her hook uses:

```json
{
  "type": "command",
  "command": "${CLAUDE_PROJECT_DIR}/.claude/hooks/check-style.sh",
  "args": []
}
```